Presenting the same agent JWT a second time should not yield a second access token. To enforce this, an authorization server that serves Claude Managed Agents compares each incoming workload authorization grant (beta, by request) with the grants it has accepted before and refuses any repeat. The value it compares is the unique ID that Anthropic sets in the `jti` claim.